**What the Zoom Plugin's Video SDK Web Skill Covers**

Anthropic's knowledge-work-plugins repository on GitHub includes a partner-built Zoom plugin for Claude, which helps plan, build and debug Zoom integrations. One of its skills, named `video-sdk/web`, gives Claude guidance on the Zoom Video SDK for Web, a JavaScript/TypeScript integration for video sessions that run in the browser. The skill's front matter sets `user-invocable: false` and lists five triggers: "video sdk web", "custom video web", "attachvideo", "peer-video-state-change" and "web videosdk".

The skill's scope has a firm boundary. It is meant for custom video sessions, not for embedded Zoom meetings. When a user wants a custom interface for a real Zoom meeting, the skill directs Claude to a different skill, `meeting-sdk/web/component-view/SKILL.md`, which covers the Meeting SDK's web component view.

The skill describes the Video SDK for Web as a JavaScript library with a broad feature set. It handles joining and leaving sessions and turning the camera and microphone on and off. Participants can share a screen or a browser tab, chat within the session and use a collaborative whiteboard. Sessions can be recorded to Zoom cloud, streamed live to RTMP endpoints and transcribed with real-time speech-to-text. The library also offers a command channel for custom command messaging, subsessions (breakout rooms), and virtual backgrounds that blur or show a custom image.

Three prerequisites are listed. The browser must be modern: Chrome 80+, Firefox 75+, Safari 14+ or Edge 80+. The developer needs Video SDK credentials, meaning an SDK Key and Secret from the Zoom Marketplace. Finally, a JWT token signature has to be generated on the server side.